# Decision Guide: Which returns-analysis Exhibit Answers the Question

The returns-analysis skill in Anthropic's anthropics/financial-services repository is intended for sizing up a private equity deal, stress-testing assumptions or preparing investment committee (IC) returns exhibits. Requests containing "returns analysis", "IRR sensitivity", "MOIC table", "what's the return at", "model the returns" or "back of the envelope" trigger it. IRR is the internal rate of return, and MOIC is the multiple on invested capital.

**How do returns move with the exit multiple and one other variable?** Use a two-way sensitivity matrix, in which each cell reads "IRR / MOIC".

- For purchase price, read entry multiple vs. exit multiple, whose template runs entry 7x–10x against exit 6x–10x.
- For operating performance, read EBITDA growth vs. exit multiple, where entry is fixed.
- For debt load, read leverage vs. exit multiple, where entry and growth are both fixed.
- For timing, read hold period vs. exit multiple.

**What do good, expected and poor outcomes look like?** Turn to the Bull, Base and Bear scenarios. Each lists revenue CAGR (compound annual growth rate), exit EBITDA margin, exit multiple, exit EBITDA, MOIC and IRR.

**Where does the return come from?** Apply the attribution formulas:

- Growth: (Exit EBITDA − Entry EBITDA) × Exit Multiple / Equity
- Multiple: (Exit Multiple − Entry Multiple) × Entry EBITDA / Equity
- Leverage: Debt paydown over hold period / Equity

The growth formula uses the exit multiple, while the multiple formula uses entry EBITDA.